Output from a `!` bash command in Claude Code used to be context only, with no automatic reply. Release 2.1.186 changed this so that Claude responds to the output automatically, and release 2.1.193 extended the same `!` bash mode with live autocomplete for file paths. Anyone who prefers the earlier context-only handling can put `"respondToBashCommands": false` in settings.json.